A call-center software team has two ideas for letting Claude operate a desktop. One has Claude clicking through a booking program while a caller waits on the line. The other has it running through the team's own app overnight to check that each screen still works.

Both would rely on the computer use tool, which gives Claude screenshots and mouse and keyboard control of an environment that the application runs. Latency is a known limitation of that tool: for interactions between a person and the AI, it might be too slow compared with someone performing the same actions directly.

The tool best suits work where speed isn't critical, carried out in trusted environments. Background information gathering and automated software testing are two such cases. The overnight test run matches that profile, while the live call puts the latency directly in front of a waiting customer.